Rafael builds a travel-planning chat app. One connected MCP server ships an interactive map for its route tool, and he wants to display that map beside the conversation.

The TypeScript Agent SDK's `readMcpResource()` fetches it. Given the server name and a `ui://` URI, it returns the server's `resources/read` result as a `SDKControlMcpReadResourceResponse`:

```typescript
type SDKControlMcpReadResourceResponse = {
  contents: {
    uri: string;
    mimeType?: string;
    text?: string;
    blob?: string;
    _meta?: Record<string, unknown>;
  }[];
};
```

Two conditions apply: TypeScript Agent SDK v0.3.280 or later, and an init message whose `capabilities` include `mcp_read_resource_v1`. Rafael should check for that capability before offering the map. What comes back is untrusted third-party HTML, so he has to render the contents in a sandbox rather than inserting them straight into his app's page.